Four product listings went smoothly through Aisha's Python review agent, which hands each listing to a helper. Now the shop owner wants four hundred checked, and she is unsure the same design will hold.

Her design uses subagents in the Claude Agent SDK: workers spawned by a lead agent. Every worker's result lands back in the lead agent's context, which is fine for four delegations but not for four hundred. The plan also lives only in Claude's context, so interrupting the run restarts the work from scratch.

A dynamic workflow suits the larger batch. Claude writes a JavaScript script that the Claude Code runtime executes, results are held in script variables, and the run is resumable within the same session. It requires Claude Code v2.1.154 or later (`claude-agent-sdk` 0.2.90 and later bundle it) and consumes substantially more tokens.